One IP allowlist (beta) setting involves a trade-off. With it selected, an admin, or an owner in claude.ai, can repair the list from any location. At the same time, someone who takes over that admin's or owner's session could change the list remotely. Anthropic's recommendation is to select it. Claude Platform organizations find it in the Claude Console as **Allow admins to access this settings page from any IP address**, and Claude Enterprise organizations find it in claude.ai as **Allow owners to access this settings page from any IP address**.